`channel-digest`, a command of the partner-built Slack plugin in anthropics/knowledge-work-plugins, takes a comma-separated list of Slack channel names as its argument. The list arrives in `$ARGUMENTS`, the placeholder for what the user supplies with the command. Claude is told to parse that text into individual channel names and to clean each one. The first step of the command reads: "Parse the argument into individual channel names. Strip leading `#` and whitespace from each name."